Before handing a module to another team, Devraj wants the small stuff cleaned up too: misleading log messages, broken project conventions, and old bugs that his changes never touched. His usual review in Claude Code, run below `max` effort on Claude Opus 5.5, leaves most of these out.

Two flags on `/code-review` bring them back. `--include-nits` shows nits, meaning minor issues such as code that breaks a `CLAUDE.md` rule or a bug that harms nobody. `--include-pre-existing` shows bugs already in the codebase that the change leaves as they were. Devraj can pass either one alone, or both together:

```text
/code-review --include-nits --include-pre-existing
```

Both flags require Claude Code v2.1.339 or later. They matter because, below `max` effort on Fable models and Claude Opus 5.5 or later, the review hides these two kinds of finding by default.